**Does a Claude model support web search or code execution?**

Support for the web search tool and support for the code execution tool are reported separately in the Claude Models API, under the entries `web_search` and `code_execution`. A true value carries a limit: it means that at least one version of the tool works with the model, and it does not promise all versions. The two entries sit next to a `supported` boolean in the object named `ServerToolsCapability`.

```
web_search: CapabilitySupport
code_execution: CapabilitySupport
```